"Which fields am I still allowed to touch?" asks the builder of a crossword-construction agent, who raises the output limit for big grids and sometimes changes tool selection. The agent runs on the Claude API with a model subject to the preserved-thinking check, which ties each thinking block to the conversation that produced it.

The check covers `system`, `tools` and earlier messages. Four things sit outside it: `cache_control` markers, `effort`, `max_tokens` and `tool_choice`. Raising `max_tokens` or altering `tool_choice` therefore does not fail the check.

Being outside the check says nothing about the prompt cache. Changing top-level `effort` between requests should still be treated as starting the cache over.

Which models are checked, and what a failed check does, change with releases. Anthropic's Preserved thinking documentation gives the current behavior.